A climate modeler installed bubblewrap from her Ubuntu 22.04 repositories, yet `claude-science serve` stops with a `Sandbox unavailable:` message saying `/usr/bin/bwrap is too old`.

The sandbox in the Claude Science desktop app on Linux needs bubblewrap 0.8.0 or later, and the copy named in the message is older. She confirms the version using the path the message gave:

```bash
/usr/bin/bwrap --version
```

The remedy is to upgrade bubblewrap. Her distribution release matters here: Ubuntu 24.04's repositories carry a new enough version, and Ubuntu 22.04's don't. If she can't upgrade it, she can approve a newer copy of her own for Claude Science to use. This error comes from the old desktop app, which has closed (access ended December 16, 2026, or January 8, 2027 for Enterprise). Claude Science is now in Claude.